**Q: We run two plants and I'd like to compare their availability figures. Where does the Claude for Manufacturing daily-production-report skill get planned production time from, and why is the definition printed in each report?**

The plugin's `onboarding` skill captures the definition for each site: scheduled shift hours minus whatever that plant excludes. The daily-production-report skill tells Claude to read it from the `## Plant context` block and to state it in the report.

It is stated because availability is run time divided by planned production time, so the figure depends on the denominator. Two plants computing availability against different denominators are not comparable. Neither is one plant before and after it changes its definition. Check that your two reports state the same definition before comparing the numbers.